To have a codebase analyzed for suitable Claude Code automations, a user can write a prompt such as "help me set up Claude Code", "what hooks should I use?" or "recommend automations for this project". Prompts like these invoke the automation recommender, which examines the project and returns its suggestions. The recommender belongs to Claude Code Setup, a plugin listed in the Claude marketplace on claude.com.